A birdwatching society has a phone app for logging sightings and a terminal tool that volunteers run on remote machines over SSH. Both offer a Claude login, and the developer must choose where the browser returns afterward.

In Sign in with Claude (beta), an app that waits for the result finishes the sign-in on the device that started it, and the kind of app determines the redirect URI. A desktop or CLI app can use a local redirect URI. For the terminal tool over SSH, the volunteer forwards that URI's port. A mobile app can use its own HTTPS redirect URI that opens the app. That HTTPS address might open in a browser instead, so the society's server at that URI must discard the one-time code and redirect to an error page.